An engineering manager notices that her developers spend most sprints rewiring model calls and patching schemas each time the pipeline changes. She wants evidence that switching tools can free that time.

AirOps, a startup building content agents for marketing teams, went from its first Claude Agent SDK prototype to production in weeks. CEO Alex Halliday contrasted this with earlier tools: "Previous orchestration frameworks were brittle. Setup decisions sometimes required full refactors, and testing different configurations took enormous effort." With the SDK, he said, "Time to quality went from 60 hours to 5 hours."

The engineers' work changed as well. By Halliday's account, they used to reroute LLM calls, update schemas and deal with orchestration configurations whenever they made changes. "Now we focus on output quality and the human-to-agent experience," he said. The team spends the reclaimed time refining outputs and catching edge cases before customers hit them.